# The Flashcards Skill in the Law-Student Plugin

The `law-student` plugin in Anthropic's GitHub repository anthropics/claude-for-legal includes a skill called `flashcards`, which a student runs as `/law-student:flashcards`. It either generates or drills flashcards for black-letter memorization, meaning memorization of the rules themselves. Three features define it: Leitner-style buckets, in which a card moves up or down between groups according to how well it was recalled; a markdown file of cards for each subject; and a drill mode in which the student grades their own answers.

The skill's rationale rests on a division of labor between two study tools. In its words, "Outlines are for synthesis; flashcards are for memorization." It adds that the bar exam and most law school exams reward fast rule recall. To serve that goal, it draws cards from the student's outline, notes or casebook excerpts, drills them with light spacing, and keeps a record of which rules have stuck and which have not.

Its stated ambition is limited. The skill says that it is not a full spaced-repetition (SRS) system, and it calls its simple buckets "Good enough to study, light enough to maintain." Students who want Anki are told to use Anki. This skill is for a student who is already in chat and wants a quick drill.

Its description lists when it applies: the user says "drill flashcards", "make flashcards from" or "quiz me on cards", or wants to memorize rules. The argument hint gives a subject followed by one of five mode flags:

```
[subject] [--generate | --drill | --review | --stats | --session <n>]
```